Luis added a home-made label to the top level of his Claude Code plugin's manifest, `.claude-plugin/plugin.json`, to record which squad owns it. The plugin kept working, yet the validator now prints a warning, and he wonders whether something is broken.

```json
{
  "name": "deploy-tools",
  "ownerSquad": "payments"
}
```

The plugin is not broken. When Claude Code meets a top-level field it doesn't recognize, it strips the field and loads the plugin anyway. `claude plugin validate` reports each such field as a warning, and passing `--strict` turns those warnings into failures.

For his own data Luis can use `metadata`, a recognized free-form object that Claude Code doesn't read. The leniency covers top-level fields only. An unknown key inside a `userConfig` option, `channels` entry, `lspServers` config or `monitors` entry is an error that stops the plugin from loading.